In a spreadsheet of agent incidents, the maintainer of a car-rental pricing tool has a column labeled "blocked, ignore." Her reasoning is that a risky attempt that got stopped needs no follow-up.

Risk detection in self-hosted Claude Managed Agents, where Claude reviews agent sessions daily, treats those cases as worth reading. It sets a session's risk level from two things: what the agent did and how far it got.

* **High risk:** the agent did something risky, found a way to do it, or attempted to.
* **Medium risk:** the agent tried to do something risky but was blocked.

Her "ignore" column corresponds to medium risk, and medium-risk sessions should be reviewed too. Because the email from a daily check reports new high-risk sessions or paused agents, she shouldn't count on her inbox to surface the blocked attempts.